A developer who has just joined Cox Communications wants to add text generation to a cloud-hosted internal tool and is unsure which provider the company expects her to pick. Cox has a default. Eric Pace, its Head of AI, stated it in Anthropic's June 25, 2026 Q&A: "if you're going to use an LLM in the cloud, use Anthropic through Amazon Bedrock unless there's a specific reason to deviate." An LLM is a large language model, and Claude on Amazon Bedrock pairs Anthropic's systems with infrastructure from AWS. She would therefore start with Anthropic through Bedrock and choose something else only with a specific reason. Pace tied the guidance to an alignment of values between the two companies, which he said made it easy.